The `creating-financial-models` skill in Anthropic's claude-cookbooks repository supports four model types:

1. Corporate valuation: mature companies with stable cash flows, growth companies with J-curve projections, and turnaround situations.
2. Project finance: infrastructure projects, real estate developments and energy projects.
3. M&A (mergers and acquisitions) analysis: acquisition valuations, synergy modeling and accretion/dilution analysis.
4. LBO (leveraged buyout) models: leveraged buyout analysis, returns analysis using IRR (internal rate of return) and MOIC (multiple on invested capital), and debt capacity assessment.